After a team reorganization, a support engineer gets a ticket: forty Claude artifacts seem to have changed location overnight. He searches the activity log for forty matching entries, finds just one, and suspects that events were dropped.

One entry is the expected result when a whole folder was relocated. The Compliance API activity feed, `GET /v1/compliance/activities`, records `claude_artifact_folder_moved` when a folder for artifacts is moved into, out of or between other folders. This applies whether the owner or someone else moved it, and whether or not a folder is shared. The artifacts and folders inside travel along with it and are not recorded as moves of their own.

He filters on `activity_types[]=claude_artifact_folder_moved` and reads `claude_artifact_folder_id`, the tagged ID ("cfld_...") of the folder that was moved. If the forty artifacts were inside that folder, the single record explains them all.